The term "context awareness" on Claude Platform describes a model's running knowledge of how much of its context window is still free. The context window is all the text a model can reference while generating a response, including that response. With context awareness, the model plans a long-running task around the space that remains and does not have to guess at a token count. Only Claude Sonnet 4.5 and Claude Haiku 4.5 have it. Claude Sonnet 4.5 is retired on Anthropic-operated platforms, while partner-operated platforms set their own retirement schedules.